`ANTHROPIC_AWS_WORKSPACE_ID` is the environment variable that carries the workspace ID for Claude Platform on AWS, the Anthropic-operated route to the Claude API through AWS. The ID routes requests to your Claude workspace. It is required and has no default. A constructor argument can supply it in place of the variable, as in PHP:

```php
new Anthropic\Aws\Client(awsRegion: '...', workspaceId: '...')
```